Chain-of-thought (CoT) prompting is the fallback for requests where Claude's thinking is turned off. The prompt asks Claude to think through the problem first and then place its final answer inside `<answer>` tags, which lets the application extract the answer from the rest of the text. Two cases call for a different approach: Claude models with safety classifiers should use adaptive thinking instead, and Claude Opus 4.5 is sensitive to the word "think" when thinking is off.